**I'm new to administering Claude Enterprise. If I make an RBAC group from a script, how is it labeled compared with the ones our identity provider sets up?**

A group created through the Claude API gets the source type `"direct"`. The call that creates it is one of the beta organization endpoints:

```
POST /v1/organizations/rbac_groups
```

This request creates an RBAC Group in the Claude Enterprise tenant. Groups provisioned by an identity provider have a different source type, `"scim"`. The label matters because `"scim"` groups cannot be modified via the API, their membership cannot be modified via the API either, and they cannot be deleted via the API while a directory is connected.